Whether a non-compete can be used in a given state, or whether a role qualifies as exempt, depends on the jurisdiction. For questions like these, Claude is told to base each jurisdiction-specific call on sources that it has researched, cited and verified for currency, and not to recite restrictive-covenant or exemption rules from memory. This instruction comes from `/hiring-review`, the offer-letter review skill in the employment-legal plugin of Anthropic's claude-for-legal repository.